A cloud technician at a furniture maker is writing a runbook for Claude API beta calls that involve the company's keys and its Google Cloud project. She wants an entry for each failure in those two areas.

The Claude API's Beta reference defines error details objects for four such codes. Two concern External Keys. `external_key_not_found` means that the organization has no active External Key with the given ID. `external_key_provider_mismatch` means that the External Key is held by a key management service that the endpoint does not take.

The other two concern GCP (Google Cloud) projects: `gcp_project_controlled_by_another_organization` and `gcp_project_not_verified`. The latter means that the organization has not proved that it owns the Google Cloud project holding the key or bucket.

She gives the runbook four headings, each using the exact string found in the `error_code` field of the matching details object.